**I assumed an LLM judge fails any answer that doesn't match the reference nearly word for word. My RAG bot likes to add detail. Would it be marked down the way the Claude Cookbook RAG guide grades?**

That isn't how the recorded run went. In the end-to-end evaluation of the Claude Cookbook guide "Retrieval augmented generation" (July 2, 2024), the Claude 3.5 Sonnet judge graded on substance. It passed answers that had extra detail, different formatting, small wording changes, or a minor detail missing. One answer said "Claude Console" where the other said "Developer Console" and still passed. What the judge checked was whether the Generated Answer contradicted the reference Correct Answer or left out critical information.